Top-level effort is a request setting on the Claude API, and changing it while a conversation is in progress can restart the prompt cache, as a change to any request setting can. A restart gives up the shorter time to first token that comes from reading a cached prefix. Per-message effort is the append-only alternative: it adjusts effort in the middle of a conversation without a top-level change.